Omar is porting a working Python agent to his company's Node backend. He translated the message loop line by line, and now it finds no content blocks, so none of his tool-call logging fires.

The message structure differs between the two Claude Agent SDKs. In Python, content blocks are accessed directly via `message.content`. In TypeScript, `SDKAssistantMessage` wraps the Claude API message, so the blocks are one level deeper, at `message.message.content`. His port has to add that level.

Python:

```python
if hasattr(message, "content") and message.content:
    for block in message.content:
        print(block)
```

TypeScript:

```typescript
const msg = message as any;
for (const block of msg.message?.content ?? []) {
  console.log(block.type);
}
```

Both snippets belong inside the loop over the messages that `query()` streams.